A million lines of code in under two weeks was the output of the port of Bun from Zig to Rust, as Anthropic described it on July 16, 2026. Before the merge, Bun's whole existing test suite passed in CI; afterward, nineteen regressions appeared and were all fixed. In June the Rust version was shipped inside Claude Code. The engineer who ran the migration with Claude Code was Jarred Sumner, Bun's co-founder and a Member of Technical Staff at Anthropic.